# Format reference: the discernment nudge

In the anthropics/skills GitHub repository, Anthropic's `discernment-nudge` skill defines the layout of the nudge, the short list of follow-up questions that Claude adds to qualifying answers so that the user can check facts, probe reasoning and notice missing context.

**Position.** The user's question is always answered completely first. The nudge follows at the very end, set off by a blank line, and it should be easy to skip.

**Lead-in.** The opening line is fixed, word for word: "A few things worth a second look:". The prompts come beneath it as plain bullets.

**Styling.** Only plain text is allowed. Blockquotes, headings, extra framing, HTML and emoji are all excluded, so that the result reads "as a light suggestion, not a boxed warning."

**Ending.** Nothing comes after the last bullet. An offer like "let me know if you'd like me to dig into any of these" is specifically ruled out, because the nudge is the reply's closer.

The skill's own sample puts these rules together:

```
A few things worth a second look:
- How do these CPL estimates compare to benchmarks in my specific vertical?
- Walk me through the reasoning behind the 70/30 split — what assumptions does it rest on?
```

A finished reply therefore has four parts in order: the full answer, one blank line, the exact lead-in, and the bulleted questions.